**`agents.update()` for moving off the `coordinator` type**

One `agents.update()` call carrying the whole new `multiagent` block moves a Claude Managed Agents (beta) agent from `coordinator` to `multiagent_20261001`. The old `agents` entries keep their forms and become `subagents.predefined_agents`. An advisor entry becomes `advisor: {"type": "enabled", "model": ...}`. When workflows are enabled, the `system` prompt line saying when to start a run travels in that same update. In Python, where `reviewer` is a listed agent and `advisor_model` is the advisor's model:

```python
multiagent = {
    "type": "multiagent_20261001",
    "subagents": {"type": "enabled", "predefined_agents": [reviewer.id],
                  "inline_agents": {"type": "disabled"}},
    "advisor": {"type": "enabled", "model": advisor_model},
    "workflows": {"type": "enabled", "predefined_agents": [reviewer.id],
                  "inline_agents": {"type": "disabled"}},
}
```